# Comparison: two choices in Atlan's Analytics Agent plugin

Listed under Data and Databases in the Claude marketplace, Atlan's Analytics Agent plugin builds an agent for answering data questions. A user meets two choices along the way: which data to start from and where to keep the results.

## Demo or your own data

| | Demo | Your own data |
|---|---|---|
| Skill | `analytics-demo` | `analytics-build` |
| What it does | Guides a demo with sample data, metrics and dashboards | Sets up, resumes or hands off metrics on your data |
| When it is used | To try or learn Analytics Agent, resume a demo, or recover a paused sample after a setup error | For metrics in `.atlan-analytics/`: a metric's details, SQL or checks, what is ready, saving, or a new workspace |

Both skills can pick up unfinished work. The `analytics-demo` skill resumes a demo, while `analytics-build` resumes work on metrics.

## Local storage or Atlan Trident

Atlan's listing says the plugin begins by extracting the context in a user's dashboards and past queries. It then adds detailed information to that context and validates it. At that point the user decides whether to store the context locally or save it to Atlan Trident, and goes on to ask questions and build a dashboard.

The same pair of destinations applies to eval sets, which are lists of questions with known answers used to test the agent. When someone asks to build evals, the `eval-generation` skill writes 20 questions that the team already asks, each with its known answer. That set may also stay local or be saved to Atlan Trident.